**How Claude Code keeps a Remote Control connection authenticated**

Two credentials are involved when Claude Code runs a live Remote Control connection. One is the claude.ai login saved on your machine. The other is a short-lived credential for the connection itself, which Claude Code obtains and renews by using that saved login. The connection therefore depends on the login. If claude.ai stops accepting it, or no saved login remains, Claude Code stops Remote Control and needs you to sign in again. Either failure can occur during the initial connection or later, at renewal time.

Silence from the login service is handled differently from a rejection. A refresh of the saved login gets no answer in three cases: Claude Code can't reach the login service, the request times out, or the service fails without rejecting your login. Claude Code then leaves Remote Control running and tries the refresh again for as long as the connection's current credential is valid. Should the service still not be answering when that credential expires, Remote Control stops and Claude Code reports `OAuth token refresh failed`.

Versions before v2.1.238 were less tolerant. One unanswered login refresh was enough for them to stop Remote Control with `Claude.ai login expired — run /login to restore Remote Control`. Those versions also lacked the `Signed out of Claude` wording and reported those cases as `JWT refresh failed: no OAuth token — run /login`.

When Remote Control stops, the reason appears in two places: a warning, and a transcript line that begins with `Remote Control disconnected` and names the cause in its middle part:

```text
Remote Control disconnected — OAuth token refresh failed — run /login to re-authenticate
```

The local Claude Code session keeps running without Remote Control.